Comparing a professor's exams requires describing each one the same way first. The description covers how many questions there were, the length, the time limit and whether books were allowed; the topics tested and their shares; and whether questions were issue-spotters, single-issue deep dives, policy essays, short MBE-style (Multistate Bar Examination) items or a mix. It also notes how dense the facts were, which traps recur, the policy-to-doctrine ratio, and oddities like a moot court scenario or essays combined with MBE questions. Anthropic's claude-for-legal law-student plugin performs this per-exam reading in its exam-forecast skill.